**Q: We're changing our connection settings next week. Do people using Claude in Office have to do anything, or does it carry over?**

After you change the connection in the Enterprise Admin Console, ask Claude for Microsoft 365 members to select "Logout" in the add-in and sign in again. Warn them beforehand, because logging out deletes their saved Outlook conversations and writing style. There is one exception. If you're only setting a new gateway address or header, it applies without logging out, as long as the member's token still works. So a member whose token is valid at the new gateway address can stay signed in and avoid that deletion.